Capabilities, the Claude Console settings page at https://platform.claude.com/settings/capabilities, lets an organization admin turn off the web fetch tool for the whole organization. Once it is off, a Messages API request that includes web fetch in `tools` fails. The response is a 400 `invalid_request_error`, and its message says that web fetch is not enabled.